**Decision guide: choosing an agent in Claude for Financial Services**

Anthropic's anthropics/financial-services repository lists ten named agents in four functions. Find the task at hand and the matching agent follows.

**If the work is coverage and advisory:**
- For a branded pitch deck built end to end from comps, precedents and an LBO (leveraged buyout) analysis, choose the Pitch Agent.
- For a briefing pack before every client meeting, choose the Meeting Prep Agent.

**If the work is research and modeling:**
- When you start from a sector or theme and need an industry overview, competitive landscape, peer comps and ideas shortlist, use the Market Researcher.
- When you start from an earnings call and filings and need a model update followed by a note draft, use the Earnings Reviewer.
- When you need a DCF (discounted cash flow), LBO, 3-statement or comps model live in Excel, use the Model Builder.

**If the work is fund admin and finance ops:**
- GP (general partner) packages go to the Valuation Reviewer, which ingests them, runs the valuation template and stages LP (limited partner) reporting.
- Breaks go to the GL (general ledger) Reconciler, which finds them, traces root cause and routes for sign-off.
- Accruals, roll-forwards and variance commentary go to the Month-End Closer.
- LP statements go to the Statement Auditor, which audits them before distribution.

**If the work is operations and onboarding:**
- Pick the KYC (know your customer) Screener, which parses onboarding documents, runs the rules engine and flags gaps.